Callers who relied on deprecated fields of the beta telemetry destinations resource lost those fields on 2026-12-16, when the Anthropic TypeScript SDK shipped version 1.22.0. From that version, the beta resource matches the generally available API field for field and no longer sends a beta value by default. These changes accompanied the SDK's new support for telemetry destinations outside beta.